One hundred is the highest repeat count for a key press in the Claude Messages API browser toolset. The lowest is 1, which is also the default. The count is set in the optional `repeat` field, while the thing being pressed, whether a single key, a chord or a space-separated sequence, goes in the `text` string. A `tab_id` can be supplied as a third, optional field. The object holding all three is `BrowserKeyInput`, the input of the `key` action.

```json
{
  "text": "BackSpace",
  "repeat": 100
}
```